**Q: `FileUploadParams.File` wants something called `BinaryContent`. I've only got a `Stream`. And where would I tell Claude's Files API that it's a PDF?**

`BinaryContent` is the type in which Anthropic's C# SDK takes the data for an upload. It converts implicitly from a `Stream` and from a `byte[]`, so your stream can be assigned to `File` as it is. To set the file name and the content type, construct the object yourself:

```csharp
FileMetadata meta = await client.Files.Upload(new FileUploadParams
{
    File = new BinaryContent
    {
        Stream = File.OpenRead("doc.pdf"),
        FileName = "doc.pdf",
        ContentType = new("application/pdf"),
    },
});
```

`Stream` supplies the data, `FileName` names the file, and `ContentType` marks it as a PDF. The `client` is an `AnthropicClient`; calling `client.Files` without a beta header requires SDK 12.41.0 or later.